The `rbac_group_id` filter of the Claude API's beta Get Activity Summaries endpoint (`GET /v1/organizations/analytics/summaries`) applies time-of-usage attribution. For each UTC day in the series, it matches the users who held the RBAC (role-based access control) group at any point during that day. Membership is thus evaluated day by day across the range. The endpoint is available on Claude Enterprise plans and requires an API key with the `read:analytics` scope.